**When reopening an old Claude Code conversation would use much of the 5-hour limit**

Picking an inactive conversation back up can consume a noticeable share of the 5-hour usage limit. One alternative is to begin a fresh conversation, where Claude is able to look up the earlier one when the user mentions it; the other is to go ahead and resume regardless. Since version 2.1.304, Claude Code has presented these two options to Pro and Max plan users in a warning shown in that situation.